If a request to Claude on Google Cloud names two betas in two separate headers and only one takes effect, the repeated header explains it. Google Cloud uses one such header and disregards the rest. The way to send multiple betas by header is a comma-separated list of names inside one `anthropic-beta` header, like this:

```
anthropic-beta: mid-conversation-tool-changes-2026-07-01,thinking-binding-controls-2026-08-01
```